**Deciding on a base URL from the route prefix**

Look at the start of the Claude API path to know where a call goes on Claude Models on Google Cloud (Anthropic managed). If the path begins with `/v1/user_profiles`, `/v1/compliance/` or `/v1/organizations/`, no workspace belongs in the address, and the base URL is `https://claude.googleapis.com/v1/projects/{project}/locations/global/claudeOrganization/invoke`. Other endpoints, the Messages API among them, are addressed through a workspace. They use `https://claude.googleapis.com/v1/projects/{project}/locations/global/workspaces/{workspace}/invoke`, with your workspace ID in place of `{workspace}`.